**Can a gateway rely on Claude Code's classifier fallback in auto mode?**

*Q: Our gateway drops `safeguards`, and auto mode seems fine. Doesn't Claude Code always cover this itself?*

Not permanently. Server-side classifier review pairs an `anthropic-beta` value with the `safeguards` field and returns `safeguard_results`. Claude Code can switch to its own classifier requests if the pair or results are removed, tool-use IDs get rewritten, or a `400` names the value or field. In Claude Code v2.1.345 or later, that fallback ends on February 16, 2027. Starting with v2.1.319, it can already be missing in `ANTHROPIC_BASE_URL` sessions where a variable has turned feature-flag fetching off. Responses that are cut short or unreadable end in denials with no verdict. Forward everything unchanged.